Healthy prompt handling doesn't protect prompt checks if the same AI security server keeps failing on files. All checks can stop, those on tool calls included, because failures on any frame type count toward one shared limit. In Inference hooks, which only Claude Enterprise organizations have, that mechanism is the circuit breaker common to prompt, tool call and file frames. The **Test connection** test prompt has no effect on the count.